`CLAUDE_GATEWAY_LOG_FORMAT=json`, set in the Claude apps gateway's environment, changes the format of the operational log (the lines for boot, warnings, and upstream errors). Each line becomes one JSON object with three fields, `severity`, `time`, and `message`:

```json
{"severity":"INFO","time":"2026-11-04T17:03:21.512Z","message":"claude gateway listening on http://0.0.0.0:8080"}
```

The format is meant for log collectors that read each line's level from a JSON field. It requires Claude Code v2.1.319 or later on the gateway server.